`client.beta.files` has the two Ruby methods needed to retrieve files from a Claude Managed Agents session (beta). `list` receives the session ID as `scope_id` along with `betas: ["managed-agents-2026-04-01"]` and returns entries in `data`. `download` receives one entry's `id` and returns content that is read with `read`. `File.binwrite` then stores the result on disk.

```ruby
files = client.beta.files.list(scope_id: "sesn_abc123", betas: ["managed-agents-2026-04-01"])
content = client.beta.files.download(files.data[0].id)
File.binwrite("output.txt", content.read)
```